`agent.message` and `session.status_idle` are two of the events handled by an app that hosts the commerce-agents shopping agent on Anthropic's Managed Agents. The first carries assistant text, which the app renders as chat. The second, when it arrives with `stop_reason: requires_action`, signals that a write is waiting for confirmation. In that case the app shows its own UI and replies with a `user.tool_confirmation` event.